**Sending files to apps without a paid plan**

A nursing student uses Claude without paying. A classmate with a subscription had Claude send study notes to a connected app, and she wants to know whether she can do the same.

The feature is Claude's connector file transfers, which let a user ask Claude to send a file to a connected app or save a file the app offers. Two limits apply on the Free plan. File transfers work in chats only, and Claude's changelog entry "Transfer files with connectors" said that on the Free plan they "are still rolling out."

The student should therefore make her request in a chat. Because the rollout was unfinished at the time of the announcement, the feature may not have reached her account then. Transfers are on for Pro, Max, and Ultra plans, which explains a classmate on one of those plans having them.